**Anthropic PHP SDK 0.49.0: `compaction`, `thinking_mismatch_allowed`, `url_sources`**

Version 0.49.0 of the Anthropic PHP SDK, released on 2026-09-15, added the `compaction` parameter together with signed compaction blocks, as a beta feature. It also added `thinking_mismatch_allowed` entries to `input_transformations`, likewise in beta. A third addition was `url_sources` on the web fetch tool, which carried no beta label.